`SpendLimitIncreaseRequestStatus` is the Claude API type for the status of a spend limit increase request. It has exactly three possible string values: `"approved"`, `"denied"` and `"pending"`. The `status` field of the `IncreaseRequestApproveResponse` object is declared with this type.

```
SpendLimitIncreaseRequestStatus = "approved" or "denied" or "pending"
```